# Decision guide: which part of "Getting Started with Claude Design" fits your team

Anthropic's on-demand webinar "Getting Started with Claude Design" is built around a diagnosis. In Anthropic's view, most teams either don't know when to use Claude Design, its product for building decks, one-pagers and prototypes, or they haven't done the one setup step, which is importing their design system. The situations below map a team's position to the webinar's topics.

**The team can't tell when Claude Design is the right tool.** The relevant topic is "When to use Claude Design." It compares Claude Design with a general chat tool across four kinds of output, namely decks, one-pagers, social graphics and mockups, and it identifies where Claude Design comes out ahead as well as where it doesn't.

**The team hasn't set Claude Design up for its brand.** Look to "How to import your design system." Anthropic says this import makes every output follow the company's brand guidelines and keeps every deck, doc and graphic on brand with no designer in the loop.

**The team wants to see a deliverable finished.** That is the job of "How to go from brief to final export," a live workflow that moves from an outline to PowerPoint, Google Slides or another tool of the user's choice.

**The team has no designer.** Anthropic's position is that design training isn't required: a person who is not a designer can build a polished, on-brand deck, one-pager or prototype in Claude Design.